The code execution tool, which lets Claude run code in a sandboxed container through the Claude API, is priced according to how it is used. It is free when used with the web search or web fetch tools. In other cases, each organization gets 1,550 free hours per month, and usage beyond that allowance costs $0.05 per hour.